SEP-2133, the Model Context Protocol (MCP) extensions proposal created 2025-01-21, does not specify every part of an extension system. Its admittedly incomplete list of omissions has three items. Schema: there is no mechanism for extensions to advertise how they modify the schema. Dependencies: it is not stated whether or how extensions depend on core protocol versions or on other extensions and their versions. Profiles: no way of grouping extensions is given. These were deferred so that an initial structure could get off the ground, and they may be added later.